**Keep-tail compaction and background compaction**

Keep-tail compaction is a form of on-demand compaction, the Claude Messages API feature in which Claude writes a summary of earlier messages at the application's request. It summarizes the older turns and leaves the last few turns verbatim after the summary. Background compaction runs the compaction request while the conversation continues on its full history, then swaps the summary in on arrival. On models with preserved thinking, which lets Claude use thinking blocks from earlier turns, the thinking blocks in kept turns can stay valid, though only under stated conditions.